**When my agent finishes its task, who cleans up the conversation record: Claude Managed Agents or me? And does ZDR change the answer?**

Cleanup is yours. Sessions in Claude Managed Agents (beta) are stateful resources that maintain conversation history across multiple interactions, and their transcripts persist until you delete them. The agent finishing its task doesn't remove the transcript.

As for zero data retention (ZDR), Claude Managed Agents is not eligible for it. There is a single exception, which is self-hosted Managed Agents under Legacy ZDR. Both parts of that condition matter: it covers the self-hosted form, and it covers Legacy ZDR. Outside that case, treat sessions as not covered by ZDR, and delete any transcripts you don't want kept.